A diff of consecutive Messages API requests is the primary detector for preserved-thinking breaks in the Claude API. Preserved thinking binds each `thinking` block's `signature` to the system prompt, tools and messages that came before it, so editing earlier content invalidates later blocks. A diff such as the `prefix_diff.py` script reads only what your application sent, which makes it work whatever shape the response takes. Three API surfaces confirm and explain its findings. From most to least reliable, they are the `input_transformations` response field, the unpublished `anthropic-thinking-prefix-mismatch` header, and the 400 text returned when `prefix_mismatch_behavior` is `"error"`.